Olu leads commercial contracts at a logistics company, and his team has firm habits about which clauses it accepts. He doubts that a general tool would know them, and he does not want to explain them again for every task.

Claude for Legal, the anthropics/claude-for-legal repository, handles this through its practice-area plugins, which cover in-house, firm and academic legal work. Each plugin is built around two things. The first is a cold-start interview that learns the user's playbook, meaning the team's own way of handling its work. The second is a practice profile kept in a `CLAUDE.md` file, which every skill reads from. Olu would go through the interview so that the plugin learns his playbook, and each skill he runs would then draw on the same `CLAUDE.md` profile.